**I filled in a setup dialog for a Claude Code plugin. Where did my answers go, and do I need to copy them into a settings file myself?**

There's nothing to copy. That dialog comes from the plugin's `userConfig` definition, and when you complete it, Claude Code saves the non-sensitive answers under the `pluginConfigs` key in your user settings file, `~/.claude/settings.json`. Entries there are keyed by plugin ID, such as `deployer@acme-tools`, so each plugin has its own block of values. Because Claude Code writes the key for you, editing it by hand isn't necessary. Only non-sensitive answers land in `pluginConfigs`; options that are sensitive are stored separately, in the macOS Keychain or in `~/.claude/.credentials.json`.